Choosing where a Claude API request's model inference runs became possible on February 5, 2026. At introduction, restricting inference to the US was offered at 1.1x pricing, with the condition that the model was released after February 1, 2026. The request parameter that carries the choice is `inference_geo`, and Anthropic introduced it under the name data residency controls.